Growth marketer Simone answers brand-policy questions from memory, rewrites campaign threads into drafts, checks on leads for colleagues, and compiles weekly numbers for her Slack channel. She wants help with all four and needs to tell her admin which tools to link.

Claude Tag, Claude in Slack, supports marketing teams in each area. It answers policy questions from team docs, drafts from campaign threads, checks lead state, and posts a weekly metrics digest. The connections, tools an admin links for the channel, vary by recipe:

- HubSpot or Salesforce
- Google Drive, Notion or Confluence
- BigQuery or Snowflake for the metrics digest

Simone can post `@Claude what can you access from this channel?` to see what is already linked, then ask an admin to add whatever her chosen recipes still lack.